**`extraKnownMarketplaces` and `strictKnownMarketplaces` for plugin suggestions**

`extraKnownMarketplaces` and `strictKnownMarketplaces` are the two Claude Code managed settings keys in which an administrator can declare where a plugin marketplace comes from. To enable plugin suggestions from any marketplace except the official Anthropic one, that declaration is required in addition to listing the marketplace in the `pluginSuggestionMarketplaces` allowlist. Either key will do: the source can be the entry for that marketplace name in `extraKnownMarketplaces`, or an entry in `strictKnownMarketplaces`.